Serving a new certificate on the first host does not finish the job for a Claude Enterprise MCP tunnel that runs on several Docker Compose hosts. During the move to a certificate authority (CA) that setup added, the tool call test waits until all hosts have the new server certificate, so copy it to each added host. For a research preview tunnel, these instructions require release 3.0.0 or later.